Rotating a Claude for Government admin API key means replacing the read-only credential that a tool uses. This order avoids interrupting the tool:

1. Create a new key with the same choices under **This key can read**.
2. Switch the tool to the new key.
3. Confirm that data still arrives.
4. Revoke the old key.

Revoking comes last because it takes effect immediately and can't be undone.